Admin API keys and tokens come first in any script that administers a Claude organization. They are the credential a program uses for management, in a Claude Console organization or a Claude Enterprise organization alike. Once the script holds one, it calls the API suited to the job: the Admin API, the Usage and Cost Analytics API, the Analytics APIs or the Compliance API. Only admins create Console Admin API keys, and an Enterprise Admin API key reaches just the APIs its scopes cover.